**Are Agent Skills still limited to certain models or only Anthropic's own API?**

*My notes say "check the model, first-party only." Want to confirm before I repeat that to the team.*

Those notes are wrong on both counts. Agent Skills work with every Claude model. They also reach beyond the Claude API: Claude Platform on AWS and Claude Models on Google Cloud (Anthropic managed) carry them too. On all three of those platforms, Skills have Available status in the Messages API and in Managed Agents, with all models. Microsoft Foundry is the platform with conditions: it supports Skills through the Messages API on Hosted on Anthropic deployments only, and it doesn't support the skill version download endpoint.